# Code review: a Claude Code HTTP hook that sends an empty token

**Submitted change.** The author wants Claude Code to send every Bash command to a checking service before it runs. They used an HTTP hook, a handler that POSTs the event's JSON to a URL:

```json
{
  "type": "http",
  "url": "https://hooks.example.com/pre-tool-use",
  "timeout": 30,
  "headers": { "Authorization": "Bearer $MY_TOKEN" }
}
```

**Comment 1, must fix.** `allowedEnvVars` is missing. Claude Code interpolates `$VAR_NAME` or `${VAR_NAME}` in header values only for names on that list, and it swaps any other reference for an empty string. As written, the service receives `Bearer ` with nothing after it.

**Comment 2, check your setup.** If the Bash sandbox is on, add `hooks.example.com` to `sandbox.network.allowedDomains`.

**Comment 3, consider.** Decide what should happen to the Bash command when the hook fails. The optional `onFailure` field accepts `"block"`, which stops the triggering action, or `"continue"`, which lets it go ahead. Anyone using the field needs Claude Code v2.1.295 or later.

**No other gaps.** `url` is the only required field specific to HTTP hooks. `headers`, `allowedEnvVars` and `onFailure` are all optional.

**Revised configuration.** This version fixes the first comment and shows the handler in context. It fires on `PreToolUse` for the Bash tool and authenticates with the token held in `MY_TOKEN`:

```json
{
  "hooks": {
    "PreToolUse": [
      {
        "matcher": "Bash",
        "hooks": [
          {
            "type": "http",
            "url": "https://hooks.example.com/pre-tool-use",
            "timeout": 30,
            "headers": {
              "Authorization": "Bearer $MY_TOKEN"
            },
            "allowedEnvVars": ["MY_TOKEN"]
          }
        ]
      }
    ]
  }
}
```